The Scientific Problem Selection skill for Claude acts as a collaborator for scientists in three situations. It works with them as they identify new problems, as they assess a research direction's likelihood of success versus its potential impact, and as they strategically pivot when a project hits a roadblock. With this support, scientists do not have to rely solely on intuition or ad hoc mentorship.